**Add Claude to your channels** is the part of the Claude Tag launch step that chooses which Slack channels Claude joins. When it lists public channels from the paired workspace, the Owner must select at least one, and the **Launch Claude Tag** button stays unavailable until that happens. Claude joins the selected channels at launch, so people can tag it there right away. When no channel list appears, the Owner launches first and then adds Claude from inside a Slack channel:

```text
/invite @Claude
```